**`livekit-agents>=1.5.0` on win32**

`livekit-agents>=1.5.0` is a tau2-bench requirement with no win32 resolution, according to the τ-bench setup guide of Anthropic's "Picking the Right Model" workshop. The guide lists it third among three install failure modes, which are ordered by likelihood and are especially relevant on `uv`. The mitigation is to drop the `voice` extra from `pyproject.toml`. The workshop's airline smoke test needs only the base install, so it runs without that extra.